The regular `client.messages.create` method in the Claude API TypeScript SDK is all that a mid-conversation system message requires, with no beta header. `MODEL_ID` must name a model that supports the feature, since unsupported models return a 400. The stable top-level `system` block keeps its `cache_control` marker, and the new instruction goes last in `messages`.

```typescript
const response = await client.messages.create({
  model: MODEL_ID,
  max_tokens: 16000,
  system: [
    { type: "text", text: STABLE_SYSTEM, cache_control: { type: "ephemeral" } },
  ],
  messages: [
    ...history,
    { role: "user", content: userMessage },
    { role: "system", content: "Terse mode enabled - keep responses under 40 words." },
  ],
});
```